Mei translates product copy and often grabs paragraphs from web pages and chat tools to discuss with Claude in Claude Code. Text from those places sometimes carries invisible Unicode characters, meaning characters that are in the text but show nothing on screen. To be careful, she has been routing every snippet through a small cleanup script before pasting it into the prompt.

Claude Code covers that step for pasted prompt text. If a paste carries invisible Unicode characters, Claude Code removes them. The timing is specific: removal happens when she presses Enter to submit. Mei can therefore copy a paragraph, paste it straight into the Claude Code prompt, add her question about the wording, and press Enter, and those characters are taken out at that point with no script involved.